**Q: My streaming handler for the Claude API prints text just fine, but I added a tool and I never see its arguments come through. What am I missing?**

You are probably listening for only one kind of event. Regular generated text arrives in `ContentBlockDelta` events, which a text-only handler already covers. Tool arguments, the JSON input that Claude writes for a tool call, are delivered through another event type, `InputJsonEvent`. A streaming pipeline that uses tools has to handle both.

In Python, you recognize these events by the chunk type `"input_json"`:

```python
for chunk in stream:
    if chunk.type == "input_json":
        print(chunk.partial_json)
```

Keep your existing text handling and add this branch beside it.